Seventy-three percent (73%) of Spotify's pull requests were AI-authored, and a person with an idea could reach a working prototype in an hour or two. Both figures describe Spotify at the time Boris Cherny, Creator of Claude Code, interviewed Chief Architect and VP of Engineering Niklas Gustavsson. They come from the introduction to that Office Hours Q&A, "Asynchronous coding and the end of the IDE with Spotify."